**Where output styles and hooks load from in Claude Code**

Output styles are discovered in the current working directory and its parents, in the user directory `~/.claude/`, and in managed settings. Hooks follow a tighter rule, as do other `.claude/settings.json` keys. Claude Code loads them from the current working directory's `.claude/` folder and does not fall back to parent directories. The user's `~/.claude/settings.json` and managed settings load alongside that folder.